In the Anthropic Go SDK, `BetaManagedAgentsSessionErrorEvent` is a beta stream event that reports an error in a Claude Managed Agents session without ending the read loop. Its case in the type switch prints `event.Error.Message` and contains no `break events`, since work can stay open after the error. The exits are handled by the terminated event and by an idle event whose stop reason type is not `"requires_action"`.

```go
switch event := current.AsAny().(type) { // current := stream.Current()
case anthropic.BetaManagedAgentsSessionErrorEvent:
    fmt.Printf("\n[Error: %s]\n", event.Error.Message)
}
```